**A live view that goes quiet mid-task**

Analysts at a retail chain sign in to an internal dashboard through single sign-on and watch an agent build sales reports. Since the move from self-hosted Claude Managed Agents 0.17.0 to 0.20.0, the live feed sometimes freezes. No error appears, and the report turns up finished later.

This matches a change in releases after 0.17.0. When a single sign-on token expires, the event stream, which delivers session events to the client, is closed 1 minute later. The agent's turn keeps going, and the client is sent no error.

The dashboard needs two steps whenever the stream ends. It obtains a fresh token and reconnects with it. Then it lists the session's past events to recover whatever happened while it was disconnected. Code that waits for an error before reconnecting never fires in this case.